**Hardcoded `sleep(30)` after every 429. Good enough?** *It's an old habit from other APIs, now applied to Claude Managed Agents.*

A fixed delay ignores information that the API gives you. In the Managed Agents beta, HTTP 429 with `error.type` set to `rate_limit_error` means your client has made too many requests, and the rate limit headers are where to look for retry timing. Read them and schedule the next attempt accordingly instead of guessing at 30 seconds.

Keep in mind that Managed Agents endpoints have per-organization requests-per-minute limits, separate from the Messages API token limits. Model inference inside a session still draws on your organization's standard ITPM/OTPM limits.